**Local managed MCP servers with forms run more than once**

A local (`stdio`) server in `managedMcpServers` can ask users questions with forms in Claude Desktop 20.12914.0 or later. After the first such call, each task, chat, and Code session that uses the server starts its own process, so the program runs more than once on the device. If a second process quits as it starts, Claude Desktop goes on with the first one, and forms still fail. Where a second process would do harm, such as using up a license, set each tool that shows a form to `blocked` in `toolPolicy`. Here `confirm_order` stands for such a tool:

```json
"toolPolicy": { "confirm_order": "blocked" }
```